**What happens if I just type "release MO 4001015937" to Claude for Manufacturing while we're connected to Infor M3?**

The order is not released. Releasing an MO, a manufacturing order, is a write to Infor M3, and the Claude for Manufacturing plugin's ERP connector file says its skills never call M3 write transactions, even with approval. For a request like yours, the file tells the skill to do two things. It produces a draft of the change for a person to make in M3, and it says that nothing was changed. The same applies to other M3 writes, such as approving a purchase order or changing an item price.